The Activity Feed is the part of Anthropic's Compliance API that reports what has happened across an organization. It is served at `GET https://api.anthropic.com/v1/compliance/activities`. Six kinds of activity are recorded in it: authentication, chat, file, project, administrative, and platform activity. Results come back in reverse chronological order, which puts the most recent activity at the top of the response.